Knitwear designers revise patterns with an assistant that finds a row of instructions through an exact-match tool. After leaving Claude Opus 4.1 for Claude Opus 5.6, some lookups miss rows that clearly exist, and long sessions use more input tokens than before.

Two differences specific to Claude Opus 4.1 code fit these symptoms. On Claude Opus 5.6, string parameters in tool calls keep their leading and trailing newlines. A search string ending in a newline won't equal the same row without one, so the developer reviews every tool that matches strings exactly and decides how each should treat those newlines.

The input growth comes from thinking blocks, which hold the model's reasoning. Claude Opus 4.1 strips the blocks from earlier turns. On Claude Opus 5.6 they stay in context and count as input tokens, so estimates for multi-turn sessions should include them.